A leftover balance can stay on a Claude account after the paid plan is gone and still be unusable. This happens with purchased usage credits. Ending a Claude Pro, Max, or Ultra subscription neither returns the money paid for them nor removes them from the account, but spending them requires an active paid plan. Someone who cancels expecting their purchased usage credits to be paid back won't receive a refund from the cancellation.